**Confirming the connection before sending a session**

To find out whether the worker you just started has reached its Claude Managed Agents self-hosted environment (beta), query the environment's work stats. On the Claude API this call is made from your own machine and authenticates with the Claude API key rather than the worker's environment key. The Python SDK version is:

```python
import anthropic

client = anthropic.Anthropic()
environment_id = "env_..."

stats = client.beta.environments.work.stats(environment_id)
print(stats.workers_polling)
```

A connected worker shows up as 1 or more in the printed field, `workers_polling`, named `WorkersPolling` in Go and C# and `workersPolling` in PHP and Java.